**Where each federation value goes in a pod spec**

After connecting a Kubernetes workload to the Claude API through Workload Identity Federation, an operator holds a file path and four identifiers, and the Anthropic SDK expects each in a particular environment variable of the pod. The path where the projected token is mounted goes into `ANTHROPIC_IDENTITY_TOKEN_FILE`. The `fdrl_...` rule ID belongs in `ANTHROPIC_FEDERATION_RULE_ID`, and the organization's ID in `ANTHROPIC_ORGANIZATION_ID`. The `svac_...` value fills `ANTHROPIC_SERVICE_ACCOUNT_ID`. The `wrkspc_...` value fills `ANTHROPIC_WORKSPACE_ID`, which must be present if the rule spans more than one workspace.